`httpx.Timeout(120)` looks like a cap on a whole request, but in a raw HTTP poll of Claude Managed Agents events written in Python it is not a wall-clock limit. The same holds for `timeout=(5, 60)` in `requests`. These read timeouts are per chunk, and each byte that arrives resets them. A response that trickles, whether from heartbeats, a wedged chunked-encoding body or a misbehaving proxy, can leave the call blocked indefinitely despite either setting.